Lovable, which builds apps from plain-language descriptions, changed how it works with users over time. Its first version took instructions and carried them out. Lovable then added chat-based planning, a step in which people work through what to build and how to structure it before any code is written. As that layer matured, CEO Anton Osika said, "We start seeing Lovable more as a co-founder than an AI software engineer."